**Q: I dumped the environment from a command that Claude Code ran and found an `AI_AGENT` variable I never set. Where does it come from, and what's it for?**

A: Claude Code sets it. Version 2.1.120 began setting the `AI_AGENT` environment variable for the subprocesses that Claude Code launches. The stated purpose is attribution: with the variable present, the `gh` command-line tool can attribute its traffic to Claude Code. That explains why it shows up in the environment of a subprocess started by Claude Code even though you did not define it yourself.